Price, category, seller status, region and the words of a listing can all decide whether it is rejected or flagged for review. One example clause flags a listing that names a luxury brand and costs under $100 for counterfeit review, and rejects it instead if it also asserts authenticity; another refuses blades and tools from any seller in the EU marketplace. These plain-English numbered clauses, grouped under prohibited claims, off-platform activity, counterfeit risk, and regional and seller rules, make up the sample Northwind Marketplace listing policy in the claude-cookbooks content moderation recipe from Anthropic.